The EFS setting, for Enterprise Frontier Safeguards, covers a whole workspace. Each Claude request made in a workspace where EFS is on falls under it. Encryption of that workspace's data with a customer-managed key is available as an option and isn't required. When you offer EFS to customers, in beta, the workspace uses your key if you hold the key and bucket and have one, or the customer's key if they hold them and have one.